**Our agent often saves notes to memory in the last seconds of a session. We self-host the Managed Agents sandbox, so I'm a bit nervous: do those late edits make it back, and do I have to clean up the files afterward?**

When a self-hosted Claude Managed Agents session ends normally, `EnvironmentWorker` (the Python, TypeScript or Go SDK worker that runs tools and syncs memory stores) handles both. It performs one final memory sync, spends up to 30 seconds flushing any uploads still pending, and then removes the store directories it created under `/mnt/memory/`. That teardown depends on the worker process still running, because a killed worker performs none of these steps.